Two users sign in to the same OAuth app through Sign in with Claude (beta). The first approves offline access, which lets the app keep its access, and the second signs in without it. Only the first user ends up with a lasting link on record. That user's tokens, both from the sign-in itself and from each refresh that follows, belong to the record that Anthropic makes, which is a sign-in connection. The second user's sign-in produces none.